"Prompt caching with Claude" is the Anthropic article that announced prompt caching, a feature for caching frequently used context between API calls, on the Anthropic API. At the time of that announcement the feature was released as a public beta, and it covered three models: Claude 3.5 Sonnet, Claude 3 Opus and Claude 3 Haiku.